Claude in Excel works directly in a sidebar in Excel. From there it can read your data, modify formulas and build on a workbook without you leaving the spreadsheet. That makes it a fit for continuing the analysis on a workbook that Claude created in an earlier conversation. One example is opening a workbook that audits interview signals and asking for a new tab that checks whether any signals are redundant, meaning they measure the same thing as another signal already screened for.